**Both say "eligible," so are they identical?**

*ZDR and HIPAA for Claude citations. Same status, right?*

Nearly, with one difference. For citations, the Claude feature that returns the document passages supporting each claim, both statuses begin with Eligible, but only one carries a qualifier:

| Data handling item | Status for citations |
| --- | --- |
| HIPAA | Eligible |
| Zero data retention (ZDR) | Eligible, with restrictions that apply to Covered Models |

The HIPAA status has nothing attached to it. The ZDR status comes with the Covered Models restrictions, so the model in use can matter when zero data retention is the question. In the remaining respect the two are alike: both apply to the same endpoint, `/v1/messages`, which is the Messages API.